Enterprise Frontier Safeguards figures in the one exception to the Compliance API's "not enabled" rule. Normally, every endpoint answers with a 400 reading "Compliance API is not enabled for this organization" for as long as the API is off. For a linked Claude Console organization with Enterprise Frontier Safeguards, a specific set of endpoints keeps working while its parent organization's Compliance API is off.